Mei-Ling is a data scientist who uses one language model to grade the answers of another. She has two worries. She does not know whether the grader's scores can be trusted, and she has no method for studying the answers that went wrong. Her team already uses Langfuse, the open-source LLM engineering platform for tracing, prompt management and evaluation.

The Langfuse plugin for Claude Code includes references on both subjects: error analysis and LLM judge calibration. An LLM judge is a model used as a grader, like Mei-Ling's, so the calibration reference addresses her first worry and the error analysis reference addresses her second. The plugin is used by asking Claude for help with Langfuse tasks in natural language, so she can raise either topic from Claude Code once it is installed.